Reading what a tool was actually given and what text it sent back requires more than a summary. In a Claude Enterprise organization, that content comes with a default cut at 10,000 bytes per tool input and per text entry of a tool result, which can be raised to about 1 MiB on request, alongside the user prompts and assistant responses. It is found in the local and remote session transcripts of the Compliance API. The OpenTelemetry alternative (Cowork and Claude Code) offers summarized inputs and result metadata like size and success, plus optional size-capped result content for Claude Code; its prompts and responses depend on content-capture settings.